With a release due tonight, a QA tester named Lucía has a few minutes to see whether the audio, video and connection check on her company's site still works end to end.

The check is built on the Zoom Probe SDK, Zoom's web diagnostics kit. The Probe SDK runbook in the partner-built Zoom plugin, in Anthropic's knowledge-work-plugins repository, offers four "quick probes," short observations to make before deep debugging:

1. The permissions prompt appears and resolves as expected.
2. The devices list includes the expected microphone, speaker and camera.
3. The video diagnostic renders to the selected target.
4. The network diagnostic emits stats and a final report.

Lucía opens the page and watches for each result in turn. On the fourth she needs to see both outputs, the stats and the final report.